Before her employer extends credit to a new Australian customer, a credit analyst named Mei wants to know four things: what the company's official record shows, who holds title to a property, whether anyone involved appears in bankruptcy records, and whether security interests exist. She wants current results from official records.

The InfoTrack plugin for Claude is described as covering these checks. According to its Claude marketplace listing, it performs real-time searches across official government and regulated registries, including company records, property titles, bankruptcy checks and security interests. The listing adds "and more," so those four are examples and the range is wider. Each of Mei's questions matches one of the named categories. She adds the plugin through the "Add to Claude" link at claude.com/marketplace/plugins/infotrack.